The **API credits** entry in the claude.ai settings page is shown only to subscribers who are eligible for the monthly Claude API credits of Max, Ultra, and Team plans. Ineligible subscribers, such as those on Free, Pro, or Enterprise plans, don't see it. A subscriber who thinks they should be eligible but finds the entry missing needs to contact support.